**Q: I'm a junior lawyer getting materials together. Which parts of a brief can the claude-for-legal drafting skill handle, and what does it need for each?**

The brief-section-drafter skill in Anthropic's claude-for-legal repository lists four brief sections, each with its own job and inputs:

- **Statement of facts:** tells the story in the client's frame, cited to the record. It needs the chronology, key documents and deposition cites.
- **Standard of review:** sets the bar the court applies. It needs the procedural posture.
- **Argument:** makes the legal case. It needs the issue, the authorities and the facts.
- **Conclusion:** asks for relief. It needs to know what the client wants.

Identifying which of the four is being drafted is Step 1 of the skill's workflow.